Section 10.1.7 (Clinical Monitoring) of the NIH/FDA clinical trial protocol template in the clinical-trial-protocol skill from Anthropic's healthcare repository provides two alternative example texts. One is for trials that use a separate clinical monitoring plan (CMP), and the other is for trials that do not. Each contains a line stating whether independent audits will or will not be conducted to ensure that monitoring practices are performed consistently across all participating sites. The CMP version adds a further audit purpose: ensuring that monitors are following the CMP.